A product designer named Yuki asked Claude in her team's Slack to summarize feedback on a new onboarding flow. Reading what came back, she notices it concentrates on visual polish, while she cared about where users got confused. She wonders whether handing off the job meant giving up her say in it.

It did not. Yuki is using Claude Tag, the product that puts Claude in a team's Slack workspace so that people can tag it and hand it work. After delegating a task, users can steer Claude Tag and correct it. Yuki can therefore redirect the summary toward the points of confusion. To learn how to do this well, she can take the Claude Academy course "Introduction to Claude Tag", which includes how to steer and correct it among its topics.